**I like the idea of Claude reviewing my changes, but I'd rather catch problems before I push anything. Is there a way to do that on my own machine?**

Yes. Look in the Claude Code plugin marketplace for the code-review plugin, which runs on-demand reviews locally before you push.

It serves a different stage from Code Review for Claude Code. Code Review works on GitHub pull requests, triggering when a PR opens, on every push, or on a manual request, and it posts inline comments on the PR. That feature is for Team and Enterprise plans and is unavailable with zero data retention enabled. For a check on your work ahead of the push, the code-review plugin is the one that fits.